**My workload identity federation rule covers several workspaces. How does Claude Code know which one I mean?**

You tell it with the `ANTHROPIC_WORKSPACE_ID` environment variable. This variable supplies the workspace ID for workload identity federation, and the case it serves is yours: a federation rule scoped to more than one workspace. With the ID set, the token exchange knows which workspace to target.

It is separate from the two variables that identify the rule and the organization, `ANTHROPIC_FEDERATION_RULE_ID` and `ANTHROPIC_ORGANIZATION_ID`, which you set together. Put `ANTHROPIC_WORKSPACE_ID` in your shell before starting `claude`, or under the `env` key of a `settings.json` file.